**Can you tell in advance whether a thread takes late results?**

No advance signal tells an application whether a given message thread will accept the delayed result of an async tool call. Certain threads in this Claude Messages API beta (header `message-threads-2026-08-12`, request field `thread`) reject such late results entirely. You learn this only by sending one: the continue request, which carries just the new messages, fails with status 404 and the code `thread_not_found`.